**Which helper scripts come with the single agent loop kit, and what does each do?**

Anthropic's single agent loop kit ships four in `skill/scripts/`:

- `coupling_map.py` takes a trace export and shows which subagents carry the traffic and which run together.
- `compare.py` puts two eval runs side by side on task completion, latency, model calls, tokens and cost.
- `chain_coverage.py` checks that the eval has a task for every chain of subagents that production uses, so a dropped handoff cannot go unseen.
- `estimate.py` gives a token estimate for the next eval run, based on one already measured, and afterwards shows the estimate next to the actual.